Files from one legal matter stay off limits during work on another unless `Cross-matter context` is `on`. With matter workspaces enabled, Claude loads the active matter's `matter.md` and saves outputs here:

```
~/.claude/plugins/config/claude-for-legal/employment-legal/matters/<matter-slug>/
```

If no matter is active, Claude asks the user to run `/employment-legal:matter-workspace switch <slug>` or say `practice-level`. The setting lives under `## Matter workspaces` in the practice-level CLAUDE.md and is disabled by default for in-house users, who get practice-level context. These instructions come from the wage-hour-qa skill in the employment-legal plugin of Anthropic's anthropics/claude-for-legal repository.